**Can I pull from the Activity Feed a per-request list of what happened while our Inference hooks breaker was tripped?**

The feed won't have one. For Inference hooks (Claude Enterprise only), the circuit breaker trips after sustained webhook failures from your AI security server, and from then on no per-request Inference hooks activities are recorded until it resets. What you get is one `inference_hooks_circuit_breaker_tripped` activity for each trip, and it is the feed's only record of that window. Requests in the window were governed by your organization's failure handling setting, so they were either blocked or went ahead without inspection, depending on how it was set.